Linked billing is the option for a platform that wants its customers' Claude usage billed to each customer's own organization. It addresses a different need from Sign in with Claude, the beta feature that lets people sign up for and sign in to an app with a Claude account. That sign-in feature gives the app no access to a person's Claude billing.